Members of a writing group keep starting messages with "hey claude" in their Discord channel and getting nothing back. The group's moderator wants that nickname to work.

The Claude Code Discord plugin, in Anthropic's claude-plugins-official repository, recognizes three triggers in channels set to `requireMention: true`. One is a structured `@botname` mention typed through Discord's autocomplete. Another is a reply to one of the bot's recent messages. The third is a match against any regular expression in the `mentionPatterns` setting, and this is the one the moderator needs:

```
/discord:access set mentionPatterns '["^hey claude\\b", "\\bassistant\\b"]'
```

The first pattern matches messages that begin with "hey claude", and the second matches the word "assistant". Any one of the three triggers is enough to make the bot respond.